A developer with an individual Claude Console account can't create an Admin API key until an organization exists. One route is to set one up in the Console at `platform.claude.com/settings/organization`, the Organization settings page. Another is to work with the Claude Console organization that the developer's company already has. A claude.ai Team plan organization doesn't fill this role, because that plan has no access to the Admin API.